**Claude Fable 5.2 in the advisor role**

Claude Fable 5.2 is the advisor choice that maximizes the quality lift for a Sonnet executor on complex tasks in the advisor tool (beta, Claude Platform). The executor is the model doing the work, and the advisor is the one it consults for plans. A Fable advisor is also an option for a Haiku executor that needs more intelligence, costing more than Haiku alone and less than a move to a larger executor. Outcomes depend on the task, so run your own evaluation.